Someone who has just installed the corporate-legal plugin from Anthropic's claude-for-legal repository, or whose CLAUDE.md config file still shows `[PLACEHOLDER]` markers, has setup left to do. Later needs come up too: a new deal begins, integrations need another check, or a practice-area module needs refreshing. All five situations are the stated uses of one skill, cold-start-interview, which is run with `/corporate-legal:cold-start-interview`.